The precedence levels for Claude Tag domain entries are four groups of Bundles that Agent Proxy consults in sequence in an environment that Anthropic hosts:

1. Bundles attached to the Slack channel, including by a claude.ai rule that applies a Bundle in many channels
2. Bundles attached to that channel's workspace
3. Bundles attached to your Slack defaults, which cover every workspace
4. Bundles attached more widely, such as to your organization

The search ends at the first level holding a domain entry (an allow or block rule) or a Bundle credential that matches the request. The Claude Tag API is a beta limited to Claude Enterprise organizations.